**Q: I've been searching Claude Desktop's managed settings for a key with "sign-in" in its name so that I can turn off Claude.ai sign-in, and I can't find one. Does it exist?**

It exists under a name that doesn't mention sign-in: `disableDeploymentModeChooser`. This boolean disables Claude.ai sign-in in Claude Desktop, so set it to `true` for that result. It is an MDM key, the form of a managed setting that administrators deploy through a plist or the registry. Claude Desktop v1.3834.0, released on 2026-04-21, added it as the only new key in that release, so the installs you manage need that version or a newer one to have it.